# Glossary: the `usage` field of a Managed Agents session

These terms describe the cumulative `usage` field on a session object in Claude Managed Agents (beta, header `managed-agents-2026-04-01`). The C# and Go SDKs call the field `Usage`. For the latest totals, fetch the session once it has gone idle, shown as `"status": "idle"`.

**`active_seconds`**: Time during which the session had one or more threads running. When concurrent threads overlap, the shared stretch counts once. Runtime cost is priced on this duration. A field of the same name in the session's `stats` object is a different measure: it adds up each thread's own active time.

**`cache_creation`**: Cache-creation tokens, split by cache lifetime into `ephemeral_5m_input_tokens` and `ephemeral_1h_input_tokens`.

**`cache_read_input_tokens`**: Tokens read from the prompt cache.

**`input_tokens`**: Uncached input only, totaled over all of the session's model calls.

**`list_cost`**: Everything the session has consumed so far, priced at public list rates. Its `amount` is a string holding a whole number of cents, and a `currency` code accompanies it. The value below equals $1.87:

```json
{ "amount": "187", "currency": "USD" }
```

**`output_tokens`**: Total output over all of the session's model calls.

**`server_tool_use`**: Counts of server-executed tool requests, kept for pricing. Each request counted in `web_search_requests` is priced into list cost. Web fetch has no per-request charge and is not metered, so `web_fetch_requests` reads `0`.